**Q: I've used FlitIQ on my iPhone for a while. My guess is that the Claude version runs on a separate dataset from the apps. Is that so?**

No, the data is shared. FlitIQ — FMCSA Carrier Intelligence is an MCP (Model Context Protocol) plugin, and its Claude marketplace listing says that it gives Claude access to the same data that the FlitIQ web and iOS apps use. That includes carrier identity, CSA BASIC scores, insurance details, recent inspections, recent crashes, and per-docket operating authority. Access through Claude comes with two conditions: the plugin requires a FlitIQ Pro or Team subscription, and it handles per-carrier lookups only.